**Table columns in the threat-model schema**

The threat-model schema of the Claude Cookbook vulnerability detection agent (April 22, 2026, Python Claude Agent SDK) defines three Markdown tables by their header rows:

```markdown
## 2. Assets
| asset | description | sensitivity |
## 3. Entry points & trust boundaries
| entry_point | description | trust_boundary | reachable_assets |
## 4. Threats
| id | threat | surface | asset | impact | likelihood |
```

Assets take three columns, entry points take four, and threats take six. The agent fills in the rows after reading the C program that it is assessing, `canary.c`.